A furniture store's chat assistant makes one Claude request per customer message. To review a single chat, the developer matches timestamps across a dozen trace records by eye.

The Anthropic SDK's OpenTelemetry option `conversation_id` links several calls into one conversation. The SDK writes the ID to `gen_ai.conversation.id`. There is no value by default, so the app supplies one in code and reuses it for each call in the chat. In Python, with an existing `client`:

```python
message = client.with_options(
    open_telemetry={**client.open_telemetry, "conversation_id": "conv_42"}
).messages.create(
    model="claude-opus-5-6",
    max_tokens=1024,
    messages=[{"role": "user", "content": "Does this sofa come in green?"}],
)
```

The ID must not hold personal data or secrets. TypeScript, Java and PHP call the option `conversationId`, C# `ConversationId`, Go `option.WithOpenTelemetryConversationID()` and Rust `.conversation_id()`.